**Q: I added `block_binding` to a Claude Sonnet 5.5 request that has thinking turned off and it was rejected. What is that setting tied to?**

Claude Sonnet 5.5 accepts `block_binding` only with thinking on, so putting it beside `thinking: {type: "between_tools"}` is a 400.

The setting belongs to the Claude API's history-editing check, which binds a thinking block to its conversation and covers Claude Sonnet 5.5 thinking blocks. A request fails the check when the system prompt, tool list or an earlier message has changed since the block was produced. With `prefix_mismatch_behavior` unset, such a request might or might not get the 400, so a success doesn't show that the edit is safe. Setting `thinking.block_binding.prefix_mismatch_behavior` to `"drop_block"` needs the beta `thinking-binding-controls-2026-08-01`.